# Bug hunt: two drafts that shouldn't ship

Both drafts below come from a Swift app that uses Claude for Foundation Models, the beta package that brings Claude to Apple's Foundation Models framework on the OS 27 betas. Find the flaw before reading the answer.

**Draft 1.** The release build contains this line:

```swift
ClaudeLanguageModel(name: .sonnet5, auth: .apiKey("YOUR_API_KEY"))
```

*Answer.* The `.apiKey` mode is meant for development, such as iterating in the Simulator, where App Attest can't run. Anyone can pull a key out of a shipped app. Two modes are fit for release. `.appAttest(clientID: "clid_...")` needs no back end, but it requires a physical device with a Secure Enclave. `.proxied` sends the app's requests through a back end you operate:

```swift
ClaudeLanguageModel(
  name: .sonnet5,
  auth: .proxied(headers: ["X-App-Token": "..."]),
  baseURL: URL(string: "https://api.example.com/claude")!
)
```

**Draft 2.** A planning note reads: "The model we want has no constant yet. We'll supply its ID and let the package work out what it supports."

*Answer.* The package deliberately has no shorthand that infers capabilities from an ID. It chooses request fields from what a `ClaudeModel` declares about sampling parameters, effort levels, adaptive thinking, structured output and image input, because a field the model rejects is a hard error. Compiled-in constants carry correct declarations. For any other ID, you write the declaration and pass the value as `name:`. Here `claude-experimental-x` is a placeholder ID and `auth` is your credential:

```swift
let model = ClaudeModel(
  id: "claude-experimental-x",
  capabilities: .init(samplingParams: false, effortLevels: [.low, .high])
)
ClaudeLanguageModel(name: model, auth: auth)
```